How many ledger entries will this rule really catch once every filter applies together? A controller asks this about a proposed rule that combines a fee setting, an amount range and a counterparty filter.

That question is Check 1, exact impact, in the tres-rollup-review skill of the TRES Finance plugin for Claude Code. It is the skill's core check and always runs. A rollup rule selects sub-transactions to roll up, and the skill gets the ground-truth match count from TRES Finance's `subTransactionRollupRulePreview` GraphQL query. That query runs the engine's real `query_sub_transactions` with all of the rule's filters applied server-side. Because the engine applies the filters itself, Claude never has to reconstruct them by hand, and the controller gets the count from the same logic that the engine uses.